**Can't I just hand Anthropic a single cross-account role for the EFS bucket? That's how we do it with most vendors.**

Customer-owned storage for Enterprise Frontier Safeguards (EFS, currently in beta) on Amazon S3 doesn't work that way. Anthropic's access to your bucket is split across seven IAM roles, and each one allows a single kind of work. The names follow this pattern:

```
anthropic-efs-<RoleDigest>-<ending>
```

`RoleDigest` is a 20-character value specific to your setup. The seven endings are `ingest`, `read`, `maintenance`, `media-erasure`, `verify`, `transcripts` and `review`. Anthropic writes Sealed Safety Data through the role ending in `ingest`, for example, and handles its test objects through the one ending in `verify`.